Three early moves speed an enterprise agent toward production: confirm technical readiness ahead of kickoff, name subject matter experts who really have time allocated, and settle acceptance criteria with approvers at the start. They target the work that tends to take longest, which is setting up environments, gaining system access, securing expert availability, defining scope, and getting sign-off. Building the agent is rarely the slowest part, in the experience of Anthropic's forward deployed engineers, as reported in "How Anthropic's engineers turn ideas into AI agents" (December 7, 2026).